Amara builds research pipelines for a publisher. She wants one lead agent to hand tasks to a roster of specialists, and sometimes to a copy of itself, and she asks how large that roster can be and what it may contain.

In the Anthropic Terraform provider, the `anthropic_beta_agent` resource keeps this roster in `multiagent.coordinator.agents`. It lists the agents that the coordinator may spawn as session threads, with 1–20 entries. Each entry is an agent ID string, a versioned `{"type":"agent","id","version"}` reference, or `{"type":"self"}`, which allows recursive self-invocation.

Two rules limit duplicates. Entries must reference distinct agents, and that check applies after `self` and string forms are resolved, so Amara cannot list one specialist once as a plain ID and again as a versioned reference. The list can also hold at most one `self`.